Server-wide web tool limits on self-hosted Claude Managed Agents (`web_tools.allowed_domains`, `web_tools.blocked_domains` and `web_tools.max_content_tokens`) are enforced when an agent is saved. The server won't save an agent whose configuration conflicts with them, for example one listing a domain that the server doesn't allow. An agent that already exists and is in conflict needs to be updated before you start sessions with it.